Checking a tier and controlling costs happen in different places in the Claude Console. Someone who needs to view the organization's monthly Claude API spend cap, or to enter a self-chosen spend limit, goes to `platform.claude.com/spending/spend-limits`, the Spend limits page. Someone asking which usage tier the organization holds and what its limits are right now goes to `platform.claude.com/spending/rate-limits`, the Rate limits page.